**Q: I set a plugin tool to `allow`, yet people still get approval prompts in Code. Did I break something?**

No, that is expected when Claude Code runs the plugin's MCP server. On such a server, an `allow` permission in `orgPluginSettings` of Claude Desktop on 3P removes the prompt only in the Claude tab, in Manual mode. Users are still asked in Code, and also where a device's own Claude Code settings replace the plugin server lists. A wildcard `ask` or `blocked` outranks the `allow` too.

Keep its reach in mind before granting it. The `allow` covers that name in every plugin from `allowedPluginMarketplaces`, at any address that `allowedPluginMcpServers` admits, so it is not limited to the one plugin that you had in mind.